**Over the holidays I'd like to pause a scheduled deployment. My plan is to destroy it in Terraform and unarchive it in January. Sound right?**

That plan fails at the second step. With the Anthropic Terraform provider, running `terraform destroy` on an `anthropic_beta_deployment`, the resource for a scheduled deployment in Claude Managed Agents, archives the deployment permanently. The schedule does end, so your runs would stop, but a permanent archive can't be reversed in January.

Treat destroy as retiring that deployment for good. The same archiving happens to a deployment when you destroy the `anthropic_beta_agent` it belongs to, unless you first move it to a new agent. The deployment type calls a beta API, as its `beta_` prefix signals.